Three recruiters on Elena's talent team need the interview-debrief workflow she built in Claude. The other departments have no use for it, and she doesn't want to set up a code repository or open a request with IT for three people.

Her company is on the Claude Team plan, so there is a direct route. Her workflow is a plugin, a package of files that teaches Claude how to do a job, and on Team and Enterprise plans a user can select Share to give a plugin to specific people. Elena selects Share and picks the three recruiters. The step is needed because plugins aren't shared with teammates automatically.

Share is a Team and Enterprise option. The other ways to pass a plugin along are a `.plugin` file, GitHub hosting, or an admin provisioning it across the organization.